**How do I create a new RBAC Group in my Claude Enterprise tenant through the API?**

Send a POST request to the RBAC Groups endpoint of the Claude platform's organization API:

```
POST /v1/organizations/rbac_groups
```

The call creates the RBAC Group in the Claude Enterprise tenant. A group made this way has the source type `"direct"`. That value distinguishes it from a group provisioned by an identity provider, whose source type is `"scim"`. The difference matters later on, because the API cannot rename a `"scim"` group or change who belongs to it.